`CLAUDE_CODE_SESSION_ACCESS_TOKEN` is the signed JWT held by each Claude Code session in a self-hosted environment, a feature in public beta on Team and Enterprise plans. Any code Claude runs, along with any tool or MCP server the session starts, can read this variable and present its value. For that reason, when your services derive credentials from the token, scope them to what a single coding session should be able to do. Don't grant everything the session's creator can do.